**Claude Platform on AWS: calls from unlisted addresses**

Claude Platform on AWS has exceptions to Anthropic's fixed outbound IP ranges, `160.79.104.0/21` and `153.61.208.0/20`. Its OpenTelemetry trace deliveries come from other addresses, and those addresses can change. More broadly, some calls on Claude Platform on AWS, as well as on some other clouds and regions, originate from addresses that aren't listed and that can change too.